Eighty dollars buys different amounts of input at base prices across the Claude lineup. It covers 40 million tokens at the $2 rate of Claude Sonnet 5.6 and 20 million at the $4 rate of Claude Opus 5.6. At $8, the rate of Claude Fable 5.2 and the verification-only Claude Mythos 5.2, it covers 10 million. Output follows the same ratios: $10, $20 and $40 per million tokens. Claude Haiku 5.5 starts from $0.10 input and $0.50 output. All five have 1M context and 128K max output.